**Is citations still a preview on Anthropic's own API?**

*I call the Claude API directly, no cloud provider in between. I had it in my head that document citations were experimental or limited to a few models. Where do things stand?*

On the first-party Claude API, citations have the status Available in the Messages API, for all models, and the feature is marked stable. It lets Claude return the exact passages that support each claim. With the Python SDK you use the regular `client.messages.create` call and enable citations on the document:

```python
client = anthropic.Anthropic()

response = client.messages.create(
    model="claude-opus-5-6",
    max_tokens=1024,
    messages=[
        {
            "role": "user",
            "content": [
                {
                    "type": "document",
                    "source": {
                        "type": "content",
                        "content": [
                            {"type": "text", "text": "First chunk"},
                            {"type": "text", "text": "Second chunk"},
                        ],
                    },
                    "citations": {"enabled": True},
                },
                {"type": "text", "text": "Summarize this document."},
            ],
        }
    ],
)
```

The exception to know is Claude Managed Agents, where citations are not available.